**Q: Where's the off switch for the Claude Approvals organization policy, and who can use it?**

Go to **Organization settings > Claude Ship** (claude.ai/admin-settings/claude-ship) and click **Edit** on the GitHub organization's row. You need an Owner role or the Claude Ship Admin permission. There you can turn off **Organization policy**. Picking another **Config repository**, the repository holding the organization's policy file, is done in the same place but takes an Owner.

Prepare first. Remove `"@name"` and `org/<name>` references to the current config repository from your repositories' policy files, unless the new one defines the same name. In repositories that will have no rules, check how GitHub treats stale approvals and stop requiring the **Claude Approvals** check. Afterward, dismiss Claude's approving reviews on open pull requests in those repositories.